Getting Claude to rely on a product label, and not on memory, for a child's over-the-counter medicine dose takes an addition to the system prompt. Any Claude API application where dose questions could come up, such as a parenting assistant, is a candidate. The text to add is Anthropic's medication dosing block, which opens with `<medical_guidance>` and closes with `</medical_guidance>`. Two rules govern its use: choose the block written for the model the application calls, because the wording varies between models, and copy it exactly as written instead of paraphrasing it.